Who is the author of a testimonial to the firm, in terms of client status, relationships and conflicts? In Claude for Financial Advisors, a question like this, one item checked against one connected system for the compliance skill, goes to compliance-lookup. A different job, testing a single piece of client-facing content against the seven general prohibitions of the Marketing Rule and specific content rules on performance, testimonials, third-party ratings and promissory language, falls to compliance-scan. The Claude Cowork plugin containing both is not legal advice.